The step-by-step procedure for removing a community skill is not spelled out in the Legal Builder Hub's `uninstall` skill, which is part of Anthropic's claude-for-legal repository. The detailed workflows for uninstalling, disabling and re-enabling live in a separate reference skill. Claude is therefore instructed to load that skill before any substantive work, and to apply its `uninstall` workflow to the named skill. The reference skill is called `skill-manager`.